Pro, Max, Team, and Enterprise are the plans Anthropic named for its new editing and redlining experience in a changelog entry dated December 16, 2026. Subscribers on any of these four plans can have Claude's edits to a counterparty's markup listed together as tracked changes for individual review. The experience is available through the Claude for Word add-in.